**Screen reader mode in Claude Code**

Screen reader mode was added in Claude Code 2.1.208 on July 14, 2026, as an opt-in plain-text rendering for screen reader users. Any one of three methods turned it on: a flag, an environment variable or a settings entry.

```
claude --ax-screen-reader
```

```
CLAUDE_AX_SCREEN_READER=1
```

```json
"axScreenReader": true
```

Claude Code 2.1.210, released the same day, made the mode announce permission mode changes aloud when cycling modes with Shift+Tab.